SuperLawyer is a plugin listed in the Claude marketplace and built by Law&Company (로앤컴퍼니 in Korean). It brings the Korean law expertise of the SuperLawyer service into Claude conversations. Its listing sums up three jobs in one line: "Answer Korean law questions, analyze case documents, and browse your cases." Anyone who wants to use the plugin needs a SuperLawyer account.